A legislative aide named Jonah keeps a browser open beside Claude Desktop and pastes in news excerpts whenever he needs something recent. He would rather have Claude look things up.

In Claude Desktop connected to Claude for Government, Claude can search the web for current information, but only if the organization has turned that on. Where it is on, Jonah asks his question in the message box. By default, Claude asks before every search and shows him the search it wants to run. He selects Allow once to run that search, or he turns it down. In versions before version 4 that show Chat and Cowork, he chooses Chat for web searches. If web search is missing for him, he asks his organization's owner.